**Which docs to trust for Zoom's Unreal wrapper behavior**

To determine how the Unreal wrapper for the Zoom Meeting SDK behaves, read the wrapper's own docs before anything else, and treat them as the authority on wrapper behavior. The native Zoom Meeting SDK reference comes afterward, as a cross-check on base semantics in the places where the wrapper's notes signal parity. This practical guidance is given by "Meeting SDK (Unreal) Pointers", the `references/unreal.md` file of the Zoom plugin for Claude, kept under `partner-built/zoom-plugin` in the `anthropics/knowledge-work-plugins` GitHub repository.